**`SSH not configured, cloning via HTTPS`**

This message is printed by the shell command `claude plugin install` when it falls back to HTTPS on its own for a plugin with a `github` source. The fallback is particular to that command. Installs and updates started from `/plugin` inside a Claude Code session do not fall back, and they fail for users with no GitHub SSH key unless `CLAUDE_CODE_PLUGIN_PREFER_HTTPS=1` is set. Marketplace operators should keep the variable in their instructions even after a shell install succeeds without it.